While testing a pipeline that summarizes long filings, Sofia notices that one summary simply stops in the middle of a thought. Her script passed it along anyway, since the surrounding markup looked intact.

The same symptom is visible in the Claude Cookbook recipe "Using Haiku as a sub-agent" (Python), where Claude Haiku 5.5 sub-agents extract information from Apple's quarterly PDFs and each result is displayed inside an XML tag such as `<info quarter="Q3">`. In the sample output, the Claude Haiku 5.5 extraction for Q3 FY2023 ends with a prose Summary that breaks off mid-sentence right before the closing tag:

```
Gross margin expanded to 44.5% from 43.3% in the prior-year quarter. The nine-month year</info>
```

A long sub-agent extraction can therefore come back incomplete, and a closing `</info>` tag does not show that the text inside is finished. Sofia should check how each extraction ends before relying on it.